**What could a hostile page actually do with `localhost` inside my browser container? Nothing sensitive runs there.**

Check what is listening before you conclude that. If your only network rules are enforced outside the container, such as a Kubernetes NetworkPolicy or a cloud firewall, they don't see loopback inside it. A page loaded in a session of the beta browser toolset (Claude's Python and TypeScript SDKs) can then reach anything listening there.

A DevTools port is the example to look for. It shows a list of the browser's open tabs and the address that controls each one. If your browser exposes that port on loopback, neither the NetworkPolicy nor the cloud firewall stops a page from reaching it.